Family historians using a genealogy site ask its research agent to search old parish records, and each search takes several minutes. During that time the chat is silent. A user who remembers an alternate spelling of a surname can't tell the agent until the search returns.

Async tools in Claude Managed Agents address this. With async tools on, the agent can keep working and respond to messages while its tool calls run. It makes those calls from short scripts that it writes.

The developer turns the feature on when creating a session, by setting `async_tools` to `{"type": "enabled"}`, and the client then answers each tool call when its event arrives. Managed Agents is in beta and uses the beta header `managed-agents-2026-04-01`.